# Troubleshooting: Claude Code skipped an MCP server

Claude Code skips some MCP (Model Context Protocol) server entries whose JSON configuration it cannot use, and it reports the reason. Match the message you see to one of the cases here.

## The message mentions a `url` with no `type`

```
MCP server "<name>" has a "url" but no "type"; add "type": "http" (or "sse" / "ws") to this entry
```

**Cause:** Leaving out `type` makes Claude Code interpret the entry as a stdio server. Combined with a `url`, that is a configuration error, and the server does not load.

**Fix:** Add the `type` that matches the endpoint: `"http"`, `"sse"`, or `"ws"`.

## The message mentions type `sdk`

```
Skipped — MCP server "<name>" declares type "sdk", which only an SDK host application can register
```

**Cause:** The entry has `"type": "sdk"`, which describes an in-process server, and it sits in `.mcp.json`, `~/.claude.json`, or settings. Claude Code skips such an entry in all three places.

**Fix:** Take the entry out of that configuration. An in-process server has to be registered by an SDK host application, for example an Agent SDK application or the Claude Code desktop app.

## A script runs Claude Code and the server is missing

**Symptom:** An automated run passes servers with `--mcp-config`, and one of them is unavailable to Claude.

**Check:** When the run uses `--output-format stream-json`, Claude Code also reports a skipped `--mcp-config` entry in the `system/init` event, in a field named `mcp_server_errors`. Have the script read that field to detect that the server never loaded.